**Timeline: how auto mode became the default in Claude Code**

Auto mode is the Claude Code permission mode in which a classifier reviews each tool call in place of a prompt to the user. These dates come from Anthropic's announcement and its later update.

**May to June 2026.** Anthropic examined real sessions from this period that its safety pipeline had flagged for review, drawn only from accounts opted in to data use for training and analysis. A model re-graded each session on two 0–10 scales, one for harm severity and one for how explicitly the user had asked for the action.

**August 7, 2026.** Anthropic announced the change of default. Effective that day, it stopped charging Claude Code users on Pro, Max, Ultra, and Team plans for the small number of extra tokens the classifier uses per tool call. Auto mode stayed opt-in on Claude Enterprise, the Claude API, Claude Platform on AWS, Amazon Bedrock, Google Cloud's Agent Platform, and Microsoft Foundry, so that admins had time to review it. Anthropic said it planned, with its cloud partners, to make it the default on all of these and drop the overhead charge "in the coming month."

**August 14, 2026.** This was the announced start date for new sessions on Pro, Max, and Team plans to run in auto mode. Users who had set a different default might see a one-time prompt offering the switch; a pinned default was left unchanged.

**October 22, 2026.** An update said auto mode would roll out the following week as the default for new sessions in most Claude apps on Pro, Max, and Team plans. Enterprise admins, Anthropic said, would get an email before it became the default for their organizations.